Two analysts at a logistics firm compare notes. Farah's Claude Code sessions at home have a dedicated spot where Claude drops helper scripts without asking permission. Her coworker Ben, whose sessions run through Amazon Bedrock, never sees Claude mention such a place.

Farah is seeing the session scratchpad, a per-session directory that Claude Code gives Claude for temporary files. A session has one only when all three conditions hold:

* You're signed in with a claude.ai account rather than an API key.
* The session uses the Anthropic API, not Amazon Bedrock, Google Cloud's Agent Platform, or Microsoft Foundry.
* The `enableArtifact` setting isn't set to `false`.

Ben's Bedrock sessions fail the second condition, so they get no scratchpad. Anyone on the Anthropic API who is missing it should check the sign-in method and then the `enableArtifact` value.